# Checklist: a Claude API agent whose tasks run long

Use this list before shipping an agent on the Messages API that makes several tool calls per task.

**Identify the wait users feel**
- Decide whether they notice the delay before anything appears or the time until the complete answer. Product shape determines which.
- After each change, check both waits, because shortening one can lengthen the other.

**Bound the worst case**
- The loop has a timeout.
- The loop has a turn cap.
- Every call sets `max_tokens` as its cap.
- The model receives a task budget or is told how much time has elapsed.

**Reduce what the model writes**
- The prompt requests a short output shape, or the call uses structured outputs.
- Effort is lowered across the agent, or just on routine turns. Lower effort trades some accuracy for speed.
- If the agent narrates between tool calls, the prompt asks for no commentary.

**Make the remaining wait feel shorter**
- Replies are streamed.
- The interface shows something while the model works: a thinking summary, progress updates or the running tool.
- Compaction, which summarizes a long conversation, happens in the background so that a turn does not stall on the summary.